**Leaving the earlier Code tab layout on a third-party provider**

If you use Claude Desktop with a third-party provider and new **Code** tab sessions show the environment above the prompt box (the earlier layout), updating Desktop puts it under the prompt box. The version you need depends on where sessions run, so ask your administrator when you don't know. Sessions on your organization's infrastructure need your administrator to supply v4.29.0 or later. Sessions on your own computer need v3.1623.0 or later.